Anika handles demand generation at a logistics software company. Next month she has a trade-show campaign to support and a short list of large companies her sales team wants to win, and each needs its own web page that looks like the rest of the company's site. Ploy, an AI marketing platform offered as a plugin in the Claude marketplace, lists two capabilities that fit. According to its listing, Ploy can build and update pages that match a user's brand, which covers the consistent look. The listing also says Ploy can create personalized landing pages for campaigns and for target accounts, the specific companies a business is pursuing. Anika would connect her Ploy account, start the page work as a task in her Claude conversation, review the results, and publish when ready.